`$client->beta->sessions->resources` is the part of the Claude PHP SDK that edits what is attached to a Claude Managed Agents session after creation. A resource is an attached item such as an uploaded file. This beta service offers `add`, `list` and `delete`. Adding a file to an open session returns a resource whose ID looks like "sesrsc_01ABC...".

```php
$resource = $client->beta->sessions->resources->add(
    $session->id,
    type: 'file',
    fileID: $file->id,
);
echo "{$resource->id}\n"; // "sesrsc_01ABC..."

$listed = $client->beta->sessions->resources->list($session->id);
$client->beta->sessions->resources->delete($resource->id, sessionID: $session->id);
```